**Mouse support in `/config` and long menus**

The `/config` panel in Claude Code's fullscreen rendering (research preview) lets you change a setting by clicking its value, and the mouse wheel scrolls the settings list. Both require Claude Code v2.1.271 or later. From v2.1.280, the wheel also scrolls a select or multi-select menu that holds more options than it shows at once, such as the `/model` list in a short terminal window, while the pointer is over the options.